A standing-mode run, the scheduled sweep of the crm-autopilot skill in Anthropic's small-business plugin, has seven steps:

1. Pull everything since the last run: sent and received mail with external contacts, completed calendar events and new call transcripts.
2. Resolve each item to a contact and a deal.
3. Log the activity.
4. Extract structured fields and propose updates.
5. Find deals that have gone quiet and draft the next touch.
6. Refresh the next-step queue.
7. Report what needs the owner.